`src/internal/qs/LICENSE.md` in anthropics/anthropic-sdk-typescript is the BSD 3-Clause License for the repository's vendored (copied-in) qs query string code. It permits redistribution and use in source and binary forms, with or without modification, provided three conditions are met. First, redistributions of source code must retain the copyright notice, the list of conditions and the disclaimer. Second, redistributions in binary form must reproduce those same three items in the documentation and/or other materials provided with the distribution. Third, neither the copyright holder's name nor the contributors' names may be used to endorse or promote derived products without specific prior written permission.